The Claude for Manufacturing plugin uses two keyed collections for its live dashboards. `pulse_days` holds one record per production day, keyed `<site>_<YYYY-MM-DD>`, for example `Fairview_2026-08-31`, and its shape is defined in `contracts/pulse-day-record.md`. `ncrs` holds one record per NCR, keyed `<site>_<ncr_ref>`, for example `Fairview_NCR-2026-0141`, and follows `contracts/quality-register-record.md`. The first collection backs the Operations Command Center and the second backs the Quality Register.